**`fetch_image` in the Python Claude Agent SDK**

`fetch_image` is an example custom tool, defined with the `@tool` decorator, that returns a remote image to Claude. It downloads the file with `httpx.AsyncClient`, encodes `response.content` with `base64.b64encode`, and decodes the result to an ASCII string for `data`. The `mimeType` comes from the response's `content-type` header, with `image/png` as the fallback.

```python
import base64
import httpx
from claude_agent_sdk import tool


@tool("fetch_image", "Fetch an image from a URL and return it to Claude", {"url": str})
async def fetch_image(args):
    async with httpx.AsyncClient() as client:
        response = await client.get(args["url"])

    return {
        "content": [
            {
                "type": "image",
                "data": base64.b64encode(response.content).decode("ascii"),
                "mimeType": response.headers.get("content-type", "image/png"),
            }
        ]
    }
```